`BetaTelemetryDestinationWorkspaces` is the type in the Claude API's beta Telemetry Destinations endpoints that says which of the organization's workspaces a telemetry destination covers. A telemetry destination is an OpenTelemetry destination registered for the organization. The type is a union of three variants:

```
BetaTelemetryDestinationWorkspaces =
  BetaTelemetryDestinationWorkspacesAll
  or BetaTelemetryDestinationWorkspacesInclude
  or BetaTelemetryDestinationWorkspacesExclude
```

An `include` or `exclude` destination has a workspace list, which is not part of the destination object.